Having decided that one AI agent is not enough for his nonprofit's grant-processing work, Dele faces five possible ways to organize several and no strong reason to favor any. He wants a sensible default.

For most use cases, Anthropic's April 10, 2026 post on multi-agent coordination patterns recommends starting with orchestrator-subagent, in which a coordinating agent dispatches short, bounded subtasks to other agents and synthesizes their results. Its reason is that the pattern "handles the widest range of problems with the least coordination overhead." The recommendation is a starting point: teams should observe where it struggles, then evolve toward other patterns as specific needs become clear. Dele would build the coordinator first and watch it in use. If subagents need to retain state across invocations, for instance, the post says agent teams are the better fit.